To run application code once Zoom Meeting SDK authentication succeeds on Windows, the Zoom plugin's Windows reference, part of Anthropic's knowledge-work-plugins repository, hands a callback to the authentication listener when it is constructed. That callback is a function pointer with no arguments and no return value, `void (*onComplete)()`, saved as `onAuthComplete`. Failed results never trigger it, and a null pointer is skipped. The check sits in `onAuthenticationReturn` of the `AuthServiceEventListener` template:

```cpp
void AuthServiceEventListener::onAuthenticationReturn(AuthResult ret) {
    switch (ret) {
    case AUTHRET_SUCCESS:
        std::cout << "Authentication successful" << std::endl;
        if (onAuthComplete) onAuthComplete();
        break;
```